Noticing a hole in a presentation's argument can mean opening a browser, drafting text there, and manually formatting a new slide to hold it. The shorter path is to stay in PowerPoint and describe the missing piece. A user whose fintech deck mentions AI several times without a dedicated slide can simply say so and have the slide built. Describing the gap and letting Claude fill it is a common way of working with Claude for PowerPoint.